Values that you exported in a shell can reach your self-hosted Claude Managed Agents server without your intending it. Docker Compose passes a base URL, API key, or auth token from the terminal to the server, which then makes model calls with them. The variables involved are `ANTHROPIC_BASE_URL`, `ANTHROPIC_API_KEY`, and `ANTHROPIC_AUTH_TOKEN`. Clear all three before issuing Compose commands in that terminal:

```bash
unset ANTHROPIC_BASE_URL ANTHROPIC_API_KEY ANTHROPIC_AUTH_TOKEN
```